An open-source maintainer wants a sandboxed agent to update files in one repository without being able to touch anything else on GitHub. In NVIDIA OpenShell, a REST-inspected rule does this, because it names the HTTP method and path as well as the host.

The OpenShell v0.1.2 policy advisor guide, copied into anthropics/claude-quickstarts, gives each endpoint a `host`, a `port`, `protocol: "rest"`, `enforcement: "enforce"` and a `rules` list of `allow` entries with `method` and `path`. Its example lets `/usr/bin/gh` send PUT requests to `api.github.com:443` only on `/repos/NVIDIA/OpenShell/contents/**`:

```json
"endpoints": [
  {
    "host": "api.github.com",
    "port": 443,
    "protocol": "rest",
    "enforcement": "enforce",
    "rules": [
      {
        "allow": {
          "method": "PUT",
          "path": "/repos/NVIDIA/OpenShell/contents/**"
        }
      }
    ]
  }
],
"binaries": [
  {
    "path": "/usr/bin/gh"
  }
]
```

The `binaries` list, beside `endpoints` in the rule, identifies the program that gets this access.